The Cube MCP server, which connects Claude to a customer's Cube financial data, has ten retrieval tools in its Claude marketplace listing, Cube Software. Each name starts with `get_`. In alphabetical order they are `get_change_history`, `get_chart_of_accounts`, `get_dashboard`, `get_dimension_children`, `get_drilldown_data`, `get_financial_slice_of_data`, `get_formula_syntax`, `get_planning_table_data`, `get_planning_table_schema_options` and `get_widget_settings_schema`.